Two choirs using a sheet-music annotation service are refused with the same `403`, and both requests are correct. The developer needs to know what to tell each director.

For `user_profile_billing_not_authorized` in Claude Platform OAuth linked billing (beta), the response gives no reason, so check each customer's connection status through the app you expect:

- **`not_connected`:** The customer hasn't linked through this app. A profile linked only through another of your apps, such as a separate test app, isn't linked to this one.
- **`disconnected`:** The connection has ended. The status's `last_revoked_reason.type` says why, and the profile shows as **Unlinked** on your User profiles page.

One director may need to link for the first time and the other to link again. Until each does, a request can bill only you, with `bill_to: "self"` in `billing_policy`.